**`/effort` and `effortLevel` changes in Claude Code 2.1.280**

`/effort` is the Claude Code command for picking an effort level, and `effortLevel` is the matching setting. Version 2.1.280 (September 22, 2026) made two changes to them. First, a level saved before `/effort` became per-model stopped applying to newly released models such as Opus 5.5, which start at their default until you pick a level. Second, Opus 4.7, Opus 4.8 and Fable 5 stopped holding their launch-default effort over `/effort` in `-p` or the Agent SDK, over a project, managed or `--settings` `effortLevel`, and over a per-model level.